The session container in Claude Managed Agents (beta) is the agent's workspace, and the service provisions one for every session. Its job is to execute the agent's tools, which covers bash commands, file operations and code. The container does not host the agent loop. That loop runs separately, on Anthropic's orchestration layer, so a session involves two locations: the orchestration layer for the loop and the container for tool execution.